While writing a log viewer for a game studio's IT team, a developer reads `actor.email_address` from every Claude event and gets errors on the ones made with API keys. The cause is the shape of `actor` in the Compliance API Activity Feed (`GET /v1/compliance/activities`). It is a discriminated union: an object whose `type` value determines which other fields are present.

The documented values of `actor.type` are:

- `user_actor`
- `api_actor`
- `admin_api_key_actor`
- `unauthenticated_user_actor`
- `anthropic_actor`
- `system_actor`
- `scim_directory_sync_actor`

The viewer should check `actor.type` first and then read the fields that belong to it. A `user_actor` has `email_address` and `user_id`, for example, while an `api_actor` is identified by `api_key_id`. Branching on the discriminator gives each of the seven kinds of actor a correct display.